**Q: Just checking before I set it up: besides jobs and candidates, the Teamtailor plugin for Claude has tools for todos and even meeting transcripts, doesn't it?**

It does. The Teamtailor plugin listed in the Claude marketplace manages todos with three tools: `create_todo`, `complete_todo` and `delete_todo`. For meetings, it has `get_meeting_event` to retrieve a meeting event and `get_meeting_event_transcript` to retrieve a meeting event's transcript. Two further tools list parts of how the Teamtailor account is organized: `list_custom_fields` covers custom fields, and `list_departments` covers departments. These sit alongside the plugin's tools for jobs, candidates, applications and screening questions.